**Can someone give me a curl command for listing Managed Agents session resources?**

*I'm new to this and just want something to paste in a terminal. I have an API key and a session ID.*

This is Anthropic's example request for List Session Resources, a beta endpoint of the Claude API:

```bash
curl https://api.anthropic.com/v1/sessions/$SESSION_ID/resources \
    -H 'anthropic-version: 2026-10-21' \
    -H 'anthropic-beta: managed-agents-2026-04-01' \
    -H "Authorization: Bearer $ANTHROPIC_API_KEY"
```

Set `SESSION_ID` and `ANTHROPIC_API_KEY` in your shell first. The command carries three headers: the API version `2026-10-21`, the beta value `managed-agents-2026-04-01`, and your key sent as a bearer token in `Authorization`. A successful call returns status 200 with the session's resources in a `data` array.